**AWS Marketplace (Claude marketplace plugin)**

AWS Marketplace is a plugin listed in the Claude marketplace on claude.com. Its listing carries the tagline "Discover, evaluate, and buy solutions for the cloud." According to that listing, the plugin gives users access to AWS Marketplace directly from Claude, where they can discover cloud solutions, evaluate them and procure them.